**When a Developer API key applies**

The Developer API key sits last in the order of Claude Platform credentials. It is intended for cases that two other methods cannot serve: signing in with the `ant` CLI, which suits a developer's own machine, and Workload Identity Federation, which suits CI or a server with an identity provider. A typical case is a tool that needs a key in order to reach Claude. Where either of the other methods works, that method is the one to pick.